**Q: Does the drug regulatory research in the clinical-trial-protocol skill run for every intervention? I assumed it always did, even for a device study.**

A: It doesn't. Step 2.2 of the research reference, Drug/Biologics-Specific Regulatory Research, runs only if `intervention_type` is "drug" or "biologics". The clinical-trial-protocol skill in Anthropic's anthropics/healthcare repository has Claude read the intervention's type from `waypoints/intervention_metadata.json`, and a device goes to the separate device-specific research step. When Step 2.2 does run, Claude is told to inform the user whenever it queries a database or reviews a document. The skill supplies formats for those status messages, such as:

```
🔍 Searching [DATABASE] for [terms]...
📄 Reviewing [TYPE]: [name/number]...
```